An operations analyst compares an exported staff list with the headcount she expects and finds people missing. The developer's export script runs without errors, so nobody knows where the records went.

When `/phone/users` or Zoom Phone call list endpoints appear to miss records, the Zoom plugin's phone reference treats it as a pagination problem, meaning results that arrive in pages. The Zoom plugin is a partner-built Claude plugin in the anthropics/knowledge-work-plugins repository. The reference says to always iterate `next_page_token` until it is exhausted and to keep query filters stable between page requests. It also advises adding deduplication and page-audit logging, which detect loops or repeated pages. The developer should confirm that the script keeps requesting pages until no token remains and sends the same filters every time, and then log each page it fetches.